One small corporate services team covers five functions for an entire network: marketing, technology, finance, risk, and people and culture. The sites it supports stretch from metro Adelaide out to regional centers such as Whyalla and Port Lincoln. They include around 50 after-school care and early learning sites, specialist programs, and the aquatic centers, fitness facilities and gymnastics centers that fall under 16 recreation contracts. This is the structure of YMCA South Australia, the nonprofit described in a Claude customer case study.